Priya runs a four-person company that makes scheduling software for veterinary clinics. She wants her product to turn messy appointment notes into tidy summaries, and so far a colleague has been doing it by hand. Her question is where a business begins when it wants its own software to call Claude.

The product that fits is the Claude API, and the way in is a Claude Console account. An organization that wants to build with the Claude API creates that account first. From there, Priya's company can create API keys, add users to its team, set up billing, and experiment with Claude on the Workbench.

One condition applies before her team starts building: access to the Claude API is subject to Anthropic's Commercial Terms of Service, so Priya should read those terms as part of signing up.